Every evening a school district's system sends that day's essays to the Claude API for draft feedback, and teachers need all of it before first period. A developer tried a speedup by timing essays one at a time on a laptop and saw each finish sooner. Whether the nightly run ends earlier is still unknown.

For a job with a finish time, the wait that usually matters is the whole job's wall-clock time at production's concurrency. Wall-clock time is the elapsed time from the job's start to its last result, and concurrency is how many requests run at once. The developer should run the job with as many parallel requests as production uses, time the current setup beside the change on the same essays, and compare when each finishes.